The method pair `.asResponse()` and `.withResponse()` opens up the HTTP layer of a call made with the Anthropic TypeScript SDK. You chain either one onto an `APIPromise`, the promise that most SDK methods return, and receive the raw `Response` object from `fetch()`, with its headers and `statusText`.

```typescript
const client = new Anthropic();

const response = await client.messages
  .create({
    max_tokens: 1024,
    messages: [{ role: "user", content: "Hello, Claude" }],
    model: "claude-opus-5-6"
  })
  .asResponse();
console.log(response.statusText);
```

Neither method hands back a `Response` when the Claude API replies with an error status. In that case each one throws an `APIError`.